Could someone flood an unrelated website by tricking many MCP authorization servers into fetching its URL? The attack is possible in principle, but it gains little. The bandwidth that the attacker spends on each request is about equal to what reaches the victim, and aggressive caching at each authorization server limits repeat fetches. This reasoning comes from SEP-991, the Final-status Model Context Protocol proposal created on 2025-07-07, which adopted OAuth Client ID Metadata Documents (JSON client metadata hosted at the URL that serves as the client ID). It concluded that the mechanism is unlikely to be an attractive DDoS vector.